A Linux machine that got Claude from a hand-downloaded package isn't enrolled in regular package updates, and the app has no self-updater to make up for it. The file route exists for cases where apt installation can't be used: the user downloads the x64 or arm64 .deb and runs `sudo apt install ~/Downloads/claude-desktop_amd64.deb`. Adding Anthropic's apt repository is highly recommended, because new versions then arrive through `sudo apt update && sudo apt upgrade` along with other packages. Both points apply to Claude Desktop on Linux, which is in beta.